**Q: Why does my Windows export of the Claude Office add-in include a `Local Storage` folder with other sites' data in it?**

On Windows, localStorage is a single LevelDB database per profile, shared by every origin (`scheme://host:port`), so it cannot be filtered down to one add-in. The `claude-for-msft-365-install` plugin's script, `scripts/export-addin-data.ps1`, copies it whole instead of dropping it. The export is grouped by signed-in Office account and then by website, and `Local Storage` sits beside the website folders.

Its size is printed on every run, including the preview you get with no arguments. If your data policy doesn't allow copying it, delete `Local Storage` from the export. Everything else in the export is Claude-only.